**Set Plugin Installation Setting and member-owned Plugins**

Set Plugin Installation Setting (`POST /v1/organizations/plugins/{plugin_id}/installation_settings/{target}`) applies only to organization-owned Plugins. A member-owned Plugin has shares instead of installation settings, so there is no installation setting for this Plugins API path to write, and the endpoint returns 404 when `plugin_id` refers to such a Plugin. The Plugins API itself is available to Claude Enterprise organizations only, apart from those with HIPAA readiness enabled.